Building agents that are hosted in the cloud, and deploying them at scale, is the job of a set of composable APIs from Anthropic called Claude Managed Agents. Its product manager, Jess Yan, labeled it "currently in beta" in her claude.com article "Product development in the agentic era," so the beta status refers to the time of that article's writing.